**I'm hoping to get a dashboard and maybe a short animated product walkthrough out of Claude. Are those the same feature, and does any paid plan include them?**

They are two different artifact kinds (work products opened beside the chat), and their availability differs. Claude Data gives you a dashboard of your data, and every chart on it shows when its data was last refreshed. It is available on paid plans. Claude Motion makes an animated explainer, chart or product walkthrough, which you can download as an MP4 file. Motion is narrower in reach: it is in beta, on Team and Enterprise plans. On Enterprise, an organization Owner also chooses which artifact kinds are switched on.